**Verifying a new trusted destination in auto mode**

Fixing repeated denials in Claude Code auto mode has a checking step at the end. First you tell the classifier that reviews tool calls about the destination it keeps blocking, either by editing `autoMode.environment` or by letting `/auto-mode-setup` draft the entries. Then you confirm the change actually applied, using this command:

```bash
claude auto-mode config
```